**Q: I honestly can't remember which email address I used for Claude. I'm still signed in on my iPhone, though. Can the app tell me?**

Yes, as long as you are already logged in to Claude for iOS. Follow these steps:

1. Open Claude for iOS.
2. Open the side menu.
3. Tap the gear or your initials at the bottom.
4. Look for your email address under Settings.

That is the address to enter when you log in to the same Claude account on another device. The check is especially useful if you signed up with Apple's Hide My Email feature, because in that case you log in elsewhere with your @privaterelay.appleid.com address and "Continue with email."